**Default approval for write tools and `toolPolicy`**

`toolPolicy` is the setting in the local Microsoft 365 connector's entry with which administrators change a tool's approval state in Claude Desktop. By default, outside Auto mode, Claude asks the user before each call to a write tool; a Code session in bypass permissions mode on 20.12914.0 or later is an exception. The prompt can offer an approval that lasts beyond one call, but not for eleven tools: `outlook_delete_event`, `outlook_respond_to_event`, `outlook_set_vacation`, and the eight send tools.